**Q: I'm new to this setup and was told to stop using our own S3 bucket for Enterprise Frontier Safeguards. Do I start by revoking Anthropic's permissions in AWS?**

Revoking access is the last step. To retire a customer-owned bucket from Enterprise Frontier Safeguards (EFS, in beta), work in this order:

1. Take the bucket off each workspace.
2. Keep the bucket, and Anthropic's access to it, while its status is **Draining**, which means no workspace uses it now but one did.
3. Remove Anthropic's access once the storage destination's delete finishes or your Anthropic account team tells you to.

Know the effect of step 1 before you begin: a workspace that stops sending Sealed Safety Data to your bucket leaves EFS.